**Q: If I have Claude message my other Claude Code session, that session gets our whole chat and the files we had open, right? I want to continue the work over there.**

No. In Claude Code's cross-session messaging, a message is only a piece of text that one Claude writes to another. The sender's conversation history never travels with it, and neither do the sender's files. That makes messaging suitable for passing along a finding, a status or a decision, where a written summary is enough. What you describe is moving a whole conversation and its context, and the way to do that is to resume the session instead of sending a message.